**Short-lived tokens or Kerberos with an MCP server in Claude Code**

*Our internal MCP server uses tokens that expire quickly, so a fixed header is useless. Can Claude Code generate them on the fly?*

Set `headersHelper` on the server to a command. Claude Code runs it while connecting and merges the output into the headers it sends; where names match, the generated header replaces the static one from `headers`. It suits Kerberos, short-lived tokens, and internal SSO. A script looks like this:

```json
{
  "mcpServers": {
    "internal-api": {
      "type": "http",
      "url": "https://mcp.internal.example.com",
      "headersHelper": "/opt/bin/get-mcp-auth-headers.sh"
    }
  }
}
```

An inline command works as well:

```json
"headersHelper": "echo '{\"Authorization\": \"Bearer '\"$(get-token)\"'\"}'"
```